**Could Claude Code's worktree cleanup wipe out my gitignored files if git refuses to remove the worktree?**

That risk was addressed in Claude Code 2.1.143 (May 15, 2026). Before that release, worktree cleanup fell back to `rm -rf` when `git worktree remove` failed, which could delete gitignored files or work still in progress.

Version 2.1.143 removed the fallback: when `git worktree remove` failed, cleanup no longer resorted to `rm -rf`, which prevented the loss of those files. If you keep untracked work or gitignored files inside a worktree that Claude Code manages, run `claude --version` and make sure that you're on 2.1.143 or later.